Project memory in Claude Code Projects (public beta) is how a correction outlives the thread it was made in. After you correct a thread, one of the parallel sessions Claude starts per task, also tell Claude to remember the correction. Claude saves it to project memory, and cloud threads started later begin with it. Memory must be on in claude.ai for Claude to save or read these notes.